**`GET /v1/sessions/{session_id}` in a spawn script**

`GET /v1/sessions/{session_id}` retrieves a Claude Managed Agents session (beta, header `managed-agents-2026-04-01`), and the session's `metadata` can be read from the result. With self-hosted sandboxes, call it from your spawn script or from the handler that `ant beta:worker poll --on-work` runs. Fill in `{session_id}` with the session ID on the claimed work item, then use the file references in `metadata` to stage files.